`key` is the browser toolset action in the Claude Messages API that presses a key or key chord. Its input type is `BrowserKeyInput`. A "+" combines modifiers with a key, as in "ctrl+a" or "cmd+shift+p". A space sequences presses, as in "Backspace Backspace Delete". Common names like "Return", "Tab", "Escape" and "BackSpace" are supported. This input presses a chord made of two modifiers and one key:

```json
{
  "text": "cmd+shift+p"
}
```